**Q: Claude Code rejected one of my skill names. Which one? How do I tell?**

Launch Claude Code from your shell in debug mode:

```bash
claude --debug
```

Then search the debug log for `[names]` to find the skill or custom command name that was refused for containing characters such as a zero-width space, an icon-font glyph, `<` or `>`. Interactive sessions also show a startup notice telling you that names were refused.

Once you've renamed the folder or file, or edited the `name:` line in the skill's `SKILL.md` frontmatter, restart the session so the fix takes effect. The restart isn't needed when the file lives in a directory that Claude Code watches for changes.